Olek writes build tooling for a robotics team and has firm habits about how code should be laid out and how he likes Claude to talk with him. He restates those preferences at the start of each Claude Code session and wants them to carry over instead.

The Remember plugin, which adds continuous memory to Claude Code, has an option for this. A user can define a persistent identity file, and with it Claude maintains a consistent personality and consistent conventions across sessions. The file is something the user chooses to define, alongside the plugin's automatic work of capturing sessions and compressing them into tiered daily logs. For Olek, the logs carry what he worked on, such as changed files and decisions, while the identity file is the place for the personality and conventions he wants Claude to keep.